The new AWS KMS key is listed in the Claude Console, yet the developer of a fitness-coaching app has no proof that Anthropic can reach it. He was about to start reading AWS logs for clues.

Claude Platform has a built-in check for customer-managed encryption keys (CMEK). In the **Encryption keys** list on the Data retention page, he clicks **Verify** next to the key. A passing check shows **Connected**. A failing one shows **Connection failed**, which is his cue to consult the CMEK troubleshooting guidance. If he does open CloudTrail, he shouldn't be alarmed: each check of the key in Claude adds four expected access-denied errors there. Verification comes before attaching the key to a workspace, and attaching can't be reversed.